A freelance analytics consultant named Tobias has taken over tag management for three small clients. He needs to inspect what is already installed, add new tracking, and remove leftovers, and he would like one toolkit for the whole cycle.

Google Tag Manager Skills by PaidSync.ai, a Claude marketplace plugin, covers those jobs with six skills:

- `gtm-container-audit` performs the container audit.
- `gtm-conversion-tags-check` performs the conversion tags check.
- `gtm-consent-mode-check` performs the consent mode check.
- `gtm-tag-build` handles the tag build.
- `gtm-publish-review` handles the publish review with rollback.
- `gtm-cleanup` handles cleanup of unused tags, triggers and variables.

Tobias can match each task to a skill. Inspecting an inherited container calls for the audit and the two checks, new tracking calls for the build and the publish review, and leftovers call for the cleanup.